**Q: Which messages go back and forth when my code reads a resource from an MCP server?**

Two messages are involved. In the Model Context Protocol (MCP), a resource is information that a server exposes so it can be included directly in a prompt. To read one, your client code sends a ReadResourceRequest to the MCP server. The server answers with a ReadResourceResult, which contains the actual content of the resource.

The direction is worth keeping straight: the request comes from your client code, and the result comes from the server. Your code can then put the returned content into the prompt for the AI model, so the model needs no tool call to reach that data.